January 22, 2027 is the retirement date to plan around for any application that still calls Claude Opus 4.5. Between its deprecation on November 23, 2026 and that retirement, the model remains functional, though Anthropic has stopped recommending it. A developer who wants to stay in the Opus line should migrate to the current Opus model, which is Claude Opus 5.6. The model being replaced first became available on November 24, 2025.